A news-digest service sees a short burst of Claude API login failures each time its identity server switches to a new signing key. By the time the on-call engineer opens a terminal, everything works again.

This matches the key cache in Workload Identity Federation. For issuers using the `discovery` or `explicit_url` mode, Anthropic caches the JWKS (the issuer's public key set) that it fetched. After the identity provider publishes a new signing key, exchanges of tokens signed with that key might fail with a signature error for up to 1 minute while the cache refreshes.

The window is avoidable. Publish the new key in the JWKS at least 15 minutes before the provider begins signing with it. Waiting doesn't help in `inline` mode, which has no automatic refresh and needs the issuer configuration updated with the new keys.